To turn a natural-language request into an action, a developer first gives Claude a defined set of tools and then states what is wanted. Choosing the right tool for the task falls to Claude, which also carries out the matching action when that is appropriate. Anthropic laid out this sequence on May 30, 2024, when it made tool use generally available for the Claude 3 model family.